**Q: My Claude Code fork is stuck waiting on a slow shell command and I need to redirect it now. Can it read my message without waiting for the command to end?**

Yes, on Claude Code v2.1.286 or later. With the fork's or subagent's transcript open, send your message with `Ctrl+Enter` or `Ctrl+X Ctrl+S`. The agent then reads it before the work it's waiting on finishes. Any shell command or subagent it's waiting on that can move to the background moves there and keeps running.

There are two exceptions. If the agent is writing a response, or is waiting on work that can't move to the background, it keeps going and reads your message once that finishes.